**Why an .msix or .ppkg file won't open from Claude Desktop**

Some Windows files install or apply something as soon as they are double-clicked. Themes, styles and troubleshooter packs belong to this group, and so do files of type .msu, .ppkg, .xbap, .gadget, .sct, .msix and .appx, including the bundled and encrypted forms of those last two. As of 2026-11-10, Claude Desktop declined to open them, through a change to file opening made in version 5.1231.0.